`g_idle_add()` is the thread-safe GLib function that the Zoom plugin's troubleshooting guide uses to schedule Zoom Video SDK calls from background threads on Linux. It queues work onto the GLib main loop, so the SDK calls run inside a callback that then deletes its context and returns `G_SOURCE_REMOVE`.

```cpp
struct CallContext {
    IZoomVideoSDK* sdk;
    std::string data;
};

static gboolean executeOnMainThread(gpointer data) {
    auto* ctx = static_cast<CallContext*>(data);
    // Make SDK calls here — this runs on the GLib main thread
    delete ctx;
    return G_SOURCE_REMOVE;
}

// From a background thread:
auto* ctx = new CallContext{sdk_, someData};
g_idle_add(executeOnMainThread, ctx);
```